**Planning a Ruby agent project: Agent SDK or something else?**

*My plan says "use the Agent SDK from Ruby." Before I commit the team to it, can someone confirm it exists? We mainly need Claude to work with our tools.*

Change the plan, because the Agent SDK is not yet available for Ruby. The Anthropic Ruby SDK (the `anthropic` gem) does support the Claude API itself, and for tool work it includes a tool runner. You reach it through the beta namespace of the client:

```ruby
client.beta.messages.tool_runner()
```

Note the `beta` in that path. The tool runner is a beta feature in the Ruby SDK, so record it as beta in your plan.